**Claude's Research feature only looks things up on the public internet, right?**

No, it covers more than the web. When Anthropic introduced Research on April 15, 2025, it said Claude can search across both a user's internal work context and the web. The internal side includes Google Workspace, where a connected account gives Claude access to email, calendar and documents. A single research task can therefore combine outside information with the user's own material. Anthropic's stated purpose for this was to help users make decisions and take action faster than before.